Managing many workspaces in a Claude API organization can call for automation: fetch the organization's current rate limits, fetch each workspace's, then apply a new cap to a workspace. All three steps can be done programmatically with the Rate Limits API. Claude Platform on AWS is an exception for the last step, since it doesn't offer rate limit configuration per workspace, and on any platform a workspace cap cannot increase the organization's limits.